In a fantasy football advisor, the "tokens thought" counter jumps up and down, and sometimes prints "None." The Python code overwrites the counter with each number from the Claude API stream, and the developer planned to deduct user credits from it too.

Those numbers come from the estimated token count, a beta feature enabled by the `thinking-token-count-2026-05-13` header. An `estimated_tokens` value on a `thinking_delta` event is an increment: the approximate reasoning tokens since the previous estimate. It is `null` when an event has no estimate. A running total needs addition and a null check on each parsed event:

```python
delta = event["delta"]
if delta["type"] == "thinking_delta" and delta.get("estimated_tokens") is not None:
    total += delta["estimated_tokens"]
```

The total suits a progress display. Credit deductions should read `usage`, which reports billed tokens. Models other than Claude Opus 5.6 and Claude Sonnet 5.6 send no estimates with `display: "summarized"`.